# Worked example: sorting Claude Code requests between the repository and the organization

A platform lead at Acme Corp has collected six requests about Claude Code and needs to decide where each one goes.

**Two requests concern a single repository.** The team wants its own script to inspect Bash tool calls, and it wants plan files stored with the code. Both go in the committed `.claude/settings.json`:

```json
{
  "hooks": {
    "PreToolUse": [
      {
        "matcher": "Bash",
        "hooks": [
          {
            "type": "command",
            "command": "\"${CLAUDE_PROJECT_DIR}\"/.claude/hooks/block-rm.sh"
          }
        ]
      }
    ]
  },
  "plansDirectory": "./plans"
}
```

The `PreToolUse` hook with the `Bash` matcher runs `block-rm.sh`, a script kept in the repository, ahead of each Bash tool call, and the script is able to block the call. `plansDirectory` keeps plan files in the repository under `./plans`.

**Three requests concern everyone.** The company wants a version floor, a week of local history, and a greeting. These go in managed settings, which administrators deploy:

```json
{
  "requiredMinimumVersion": "2.1.285",
  "cleanupPeriodDays": 7,
  "companyAnnouncements": [
    "Welcome to Acme Corp! Review our code guidelines at docs.example.com"
  ]
}
```

Versions older than 2.1.285 refuse to start, session transcripts and some other local data are deleted after 7 days, and every user sees the message at startup.

**The last request concerns one group.** The mobile developers want a greeting that points to their own guidelines. Because one deployed managed file applies to each machine or account it reaches, the lead prepares a different file or profile and deploys it to that group. If Acme Corp is on an Enterprise plan, the group can instead receive its own configuration in server-managed settings.